Google Cloud's Agent Platform was the route through which one Anthropic customer, a marketing data company serving more than 200,000 businesses, accessed Claude Sonnet 5 and Opus 5. Zero-retention agreements were in place with that customer's model and cloud providers. The customer was Supermetrics, and this setup is the one described when Anthropic published its Supermetrics case study.